**Looking up one federation issuer by ID**

Sometimes a caller knows the ID of a federation issuer and wants that issuer alone instead of the full list. In the Claude API, the caller first obtains an OAuth access token scoped to `org:admin`, either from `ant auth login --scope org:admin` or from a workload identity federation rule. The ID then replaces the placeholder in this request:

```
GET /v1/organizations/federation_issuers/{federation_issuer_id}
```

This operation is named Get Federation Issuer.